**Q: Surely the agents compile each file as they translate it in the Claude Code Migration Kit?**

A: By default they don't. The translation kickoff prompt, `prompts/04-translation-kickoff.md`, tells Claude not to run the compiler during Step 3, because the compiler "grades everything next step." Checking inside the translation step comes from adversarial reviewer agents, which cite a rule or a source line for every finding.

One exception exists. If Step 4 has dissolved into the translation loop, as described under Step 4 of the kit's README, then §0 of the migration's rulebook names a cheap in-loop referee.